Skill loading in Claude Code is visible to you. A skill is a folder of task instructions that Claude activates when your request matches the skill's description, and at the moment of that match you see the skill load in the terminal. Ask for a pull request review with a matching `pr-review` skill available, and its loading appears there.